The listing URL of a connector has this form, where `SLUG` is replaced with your listing's slug:

```text
https://claude.ai/directory/connectors/SLUG
```

It is the link target for a **Connect to Claude** button, which you place on the page shown after sign-in to your product. The button is useful because signing in to your product, including through the signing in with Claude beta, doesn't add your connector to Claude.